Staff at a language-learning app maker draft lesson plans with Claude through a reseller's platform, and the app's learners also chat with Claude through the same account. The app maker asks the reseller to cover all of that traffic with the same safeguards.

On Claude Platform, the onboarding steps for Enterprise Frontier Safeguards (EFS) can't do that. When a platform's customer serves Claude to its own customers, those steps can give EFS only to the customer's internal use, here the lesson planning. Two conditions come first: the app maker must be eligible, and it must want EFS. The reseller then has the app maker say which requests are internal. Those requests go through a workspace with EFS on, under a user profile that the onboarding steps set up for internal use only. For the learners' traffic, the reseller asks its Anthropic account team about EFS.